A freelance conversion consultant starts work on a client's bookstore website. He is unsure which goals, audience segments or groupings of pages to base his analysis on, and he would welcome suggestions inside Claude.

Four tools in the Contentsquare plugin for Claude carry "recommend" in their names:

- `recommendMappings`
- `recommendGoals`
- `recommendPageGroups`
- `recommendSegments`

Three of them match search tools in the same plugin, namely `searchMappings`, `searchGoals` and `searchSegments`. Page groups have no tool named "search"; the plugin offers `getPageGroupsForMapping` among its other tools. The consultant would add the plugin from its Claude marketplace page through the "Add to Claude" link. Contentsquare is an experience analytics platform for digital businesses, and its listing says users can ask Claude natural language questions about their analytics.